**Multi-cloud shop here. Where do async tools run, and are there any gotchas?**

Async tools on the Claude Messages API, which answer a slow call with `status: "running"` and deliver the outcome later, are stable on the Claude API, Amazon Bedrock, Amazon Bedrock (bedrock-runtime), Claude Platform on AWS, Microsoft Foundry, and Claude Models on Google Cloud in both the Anthropic managed and Google managed forms. The restrictions to note are on bedrock-runtime. There the feature works through InvokeModel only, so Converse won't do, and it isn't available in AWS GovCloud. The set of supported models also differs by platform, so confirm that your model is offered on each cloud you deploy to.